Six arguments are enough for a Python program to let Claude Opus 5.6 call tools on a remote MCP server, with Anthropic making the connection server-side. Three are `model`, `max_tokens` and `messages`. The rest turn on the beta, describe the server, and reference it by name as a toolset.

```python
client.beta.messages.create(
    model="claude-opus-5-6",
    max_tokens=1024,
    betas=["mcp-client-2025-11-20"],
    mcp_servers=[{"type": "url", "url": "https://example/sse", "name": "example-mcp"}],
    tools=[{"type": "mcp_toolset", "mcp_server_name": "example-mcp"}],
    messages=[...],
)
```

This is the minimal form of the Claude API's MCP connector, a beta feature reached through the `client.beta.messages` namespace.